**Q: We only have six sample documents to share during in-house setup. I assume the litigation-legal skills refuse to run below the minimum?**

They still run. The In-house path of the `/cold-start-interview` skill in the litigation-legal plugin (anthropics/claude-for-legal) asks for seed documents, meaning examples of your own work such as prior board memos, reserve memos, litigation hold templates, exemplar demand letters and a sample risk memo. The target is ten to twenty in total across the interview.

With fewer than ten, as with your six, the practice profile is flagged as LIMITED DATA in its footer. The consequence is quality rather than access: outputs are thinner because the skills are matching on weaker patterns.